**Triggering: why an Agent Skill's description matters**

The skill-creator enhancements that Anthropic announced on March 3, 2026 cover two different questions about an Agent Skill. One is whether the skill produces good output, which authors address by writing evals, running benchmarks and catching regressions as models evolve. The other is whether the skill triggers, meaning that it comes into use when it should. Improving skill descriptions was part of the same announcement because output quality only matters if the skill fires at the right time.

A description can fail in two directions. When it is too broad, the result is false triggers: the skill fires when it shouldn't, which is a false positive. When it is too narrow, the skill never fires, and each missed occasion is a false negative. Anthropic notes that description precision becomes critical as the number of skills grows.

Skill-creator helps authors tune descriptions for more reliable triggering. It analyzes the current description against sample prompts and then suggests edits. The suggestions are meant to cut false positives and false negatives together.

Anthropic tried the feature on its own work. It ran the tuning across its document-creation skills and reported improved triggering on 5 out of 6 public skills. That figure is Anthropic's own result, published in March 2026, and it concerns triggering, not the quality of the documents those skills produce.